Late in the month, a plant-care chatbot's retry routine began throwing a missing-key error instead of waiting. It had handled 429 responses from the Claude API for weeks by looking up how long to pause.

The lookup used `retry-after`, the header holding the number of seconds to wait before a request can be retried. Honoring it is correct, as earlier retries might fail. The mistake was treating it as always there. Some 429 responses lack it, and the 429 for reaching the spend cap (the most an organization can spend on the API in a calendar month) never has it. In Python, with the response headers in a mapping:

```python
import time

def wait_for_retry(headers):
    seconds = headers.get("retry-after")
    if seconds is None:
        return False
    time.sleep(float(seconds))
    return True
```

A `False` result tells the caller to handle the error separately.